**I'm looking at Claude Sonnet 5.6 to cut spend compared with Claude Opus 4.7. Do I give up context size, and what else should I know?**

You keep the same limits: Claude Sonnet 5.6 has a 1M-token context window and a 128K-token maximum output on the synchronous Messages API, as Claude Opus 4.7 does. Its base price is $2 per million input tokens and $10 per million output tokens, against $5 and $25 for Opus 4.7. Sonnet 5.6 uses adaptive thinking, where the model chooses how much to think, and it is always on. The effort parameter that steers it defaults to `medium` on the Claude API. Sonnet 5.6's reliable knowledge cutoff is October 2026.